**Keeping data loaded between analysis steps on Slurm**

Reloading data at every step can be avoided on a Slurm cluster that Claude Science reaches through remote control. The cost is allocation time: it is consumed until 30 idle minutes pass or the time limit arrives, which defaults to 8 hours and can be changed by asking. To get this behavior, tell Claude to run the chat's code in one Slurm job.